A user holding a transaction hash from an EVM chain may want to see the transaction itself, its status or its receipt. Claude can retrieve each of these when it has tools such as the following:

```
get_transaction_by_hash
get_transaction_receipt
get_transaction_receipt_status
get_transaction_status
```

They are supplied by the Etherscan connector, available in the Claude marketplace and built on the Etherscan API V2.